**Signeasy plugin: contract tools**

Among its 24 listed tools, the Signeasy plugin for Claude has five whose names refer to contracts:

```
signeasy_query_contracts
signeasy_count_contracts
signeasy_aggregate_contracts
signeasy_get_contract_details
signeasy_get_contract_field_values
```

The plugin's Claude marketplace listing also includes `signeasy_get_repository_filters`. The first three names use the plural "contracts" for querying, counting and aggregating, and the other two refer to contract details and contract field values.